**How do I control how long a Zoom Probe SDK test runs and how long it waits to connect? Does Zoom assign those numbers somewhere?**

Your product policy decides them. The probe-sdk skill reference in the partner-built Zoom plugin (GitHub repository anthropics/knowledge-work-plugins) lists two optional `.env` keys for timing, both measured in milliseconds. `PROBE_DURATION_MS` sets the probe duration, and `PROBE_CONNECT_TIMEOUT_MS` sets the probe connect timeout. For both, the reference says the value is "Chosen by your product policy". It adds a note for `PROBE_DURATION_MS` only, that "defaults align with SDK guidance", and makes no such remark about the connect timeout. These keys are app-level conventions that the SDK itself does not require.